A launch is six weeks out, and Hung Li, who manages projects at a design agency, has nothing set up yet: no tracker, no tasks, and no way for colleagues to ask the designers for work.

The monday.com plugin for Claude Cowork can create and edit this kind of work, and its listing gives example requests for each piece. For the tracker: "Create a project tracker for the product launch with groups for Planning, In Progress, Review, and Done". For a task: "Add a high-priority task to the tracker, assign it to me, and move it to In Progress". For intake: "Build a request form for the design team - project name, deadline, and type of asset needed". Hung types these to Claude Cowork in plain language, and the plugin's write access to monday.com is what allows the creation and edits.